**I copied `.stream()` from a Python Managed Agents example into my Java project, expecting the same method name. Isn't it identical across SDKs?**

It isn't. The method that streams a session's events in Claude Managed Agents (beta) is named differently from one SDK to the next, and Java calls it `streamStreaming()`.

- Python: `client.beta.sessions.events.stream()`
- Java: `client.beta().sessions().events().streamStreaming()`
- C#: `client.Beta.Sessions.Events.StreamStreaming()`
- Go: `client.Beta.Sessions.Events.StreamEvents()`
- Ruby: `client.beta.sessions.events.stream_events()`
- PHP: `$client->beta->sessions->events->streamStream()`
- Rust: `client.beta().sessions().events().stream()`

Without an SDK, use the CLI command `ant beta:sessions:events stream`, or call `GET /v1/sessions/{session_id}/events/stream` with curl. The stream delivers events such as `agent.message`, `agent.custom_tool_use` and `session.status_idle`, which your event loop then handles.